A community choir has a spring concert coming, and its volunteer secretary, Devon, has been asked to put something online quickly. He does not want it to look amateurish, and several older members need to find it easy to use.

One option is Website Generator by B12, a plugin in the Claude marketplace on claude.com. Its listing calls it the Website Generator MCP and says it "allows you to create a professional, engaging, and user-friendly website or web app in seconds using AI." That claim belongs to the listing, and it touches each of Devon's concerns: speed, a professional look and ease of use. It also covers both websites and web apps. Devon would begin by giving the choir's name and describing what he wants built.